The `tools` array is where the advisor model is named, in the `model` field of the advisor tool definition (Claude Messages API, beta). Replacing the advisor that the executor model consults partway through a conversation therefore counts as an edit to `tools`, and such an edit needs care if the conversation has thinking blocks. Changing the last field below, for example to `claude-opus-5-6`, is that kind of edit:

```json
{
  "type": "advisor_20260301",
  "name": "advisor",
  "model": "claude-opus-4-8"
}
```